**Worked example: giving Claude Cowork a full project at HubSpot**

Kolin Koehl, Sr. Director of Product Management and GM of Service Hub at HubSpot, offered teams a short rule for Claude Cowork, the Anthropic product that gives Claude local file access to complete tasks autonomously: "Feed it your actual work." Koehl's examples were a weekly competitive analysis and a search of customer interviews for pain points that might have been missed. The warning attached was that "If you only use Cowork for five-minute chores, you'll never feel the step-change in leverage."

A build by Tim B., Principal AI Technical Specialist at HubSpot, shows a project of that larger size.

**The task.** HubSpot's blog team needed an internal AI enablement hub with walkthroughs, prompt frameworks, Loom tutorials and a polished UI.

**The obstacle.** "Before Cowork, the content wasn't hard, the infrastructure was," Tim B. said. A polished, gated resource for non-technical writers at HubSpot required filing requests or learning new tools, or else accepting a result that looked DIY.

**The build.** Tim B. made the hub as a Claude artifact on HubSpot's enterprise plan, gated to HubSpot by default, using skills built and iterated on in a single Cowork session.

**The result.** It took one person about three hours and drew rave feedback that same week. Tim B. judged the quality much better than it would have been without Cowork and said that multi-week, multi-team projects are now typically cut to a few hours.

Cowork also spread quickly in HubSpot's product organization. Asked what was most surprising about its spread, Koehl named how quickly it clicked for product managers: a pilot immediately became the onboarding of the entire PM org.